An engineer automates a supplier's web ordering form by letting Claude click and type. His existing loop launches every action from a reply concurrently, which served him well for database lookups, and he plans to reuse it unchanged.

That loop doesn't fit here. For most tools on the Claude API, execution order is the developer's decision, but the computer use tool and the browser use tool are stricter. When Claude returns several of their member tool calls in one turn, called a batch action, the calls must run sequentially in the order they appear and stop at the first failure. This is required for these two tools, not merely an option. The skipped calls still get a `tool_result` with `is_error: true`, and each of the two tools defines the exact text to return for them.